A wedding-seating planner's reply-handling code has one branch that runs only when Claude answers with a particular phrase. The Rust developer has been rerunning the program and hoping the phrase turns up.

A mock client, a stand-in that returns responses she queues and records the requests it gets, makes the branch repeatable. The Anthropic Rust SDK (beta) provides `anthropic::transport::mock::MockHttpClient` through the `test-util` Cargo feature:

```bash
cargo add anthropic --features test-util
```

```rust
let api = MockHttpClient::new();
api.push_message(Message::mock("Table 4 is full."));

let params = MessageCreateParams::builder()
    .model(Model::ClaudeOpus5_6)
    .max_tokens(1024)
    .messages([MessageParam::user("Seat the Rivera family")])
    .build();
let message = api.client().messages().create(params).await?;

assert_eq!(message.text(), "Table 4 is full.");
assert_eq!(api.last_request().json()["max_tokens"], 1024);
```

`push_message()` queues the reply, `api.client()` gives the client to call, and `last_request()` exposes what her code sent. The message types come from `anthropic::types::messages`.